**I opened our team's shared cloud environment in Claude Code to add a domain, and I can't edit anything. Is it broken?**

It's working as designed. An organization-shared Claude Code cloud environment opens read-only in the environment selector, the control where you start cloud sessions. The steps for editing **Allowed domains** from there apply only to environments that are your own.

For a shared one, ask an Owner of your organization to make the change. An Owner adjusts its network access from the **Cloud environments** page in admin settings, at https://claude.ai/admin-settings. Tell them which host is blocked. If your organization has the unified HIPAA configuration applied, network access follows that configuration's separate procedure.